An operations engineer restarts a server for routine maintenance, and its long-running listening streams simply drop. He wants an orderly way to tell connected clients that the server is ending the stream on purpose.

The Model Context Protocol (MCP) has one for the `subscriptions/listen` RPC. SEP-2575 ("Make MCP Stateless", created 2025-06-18) originally stated that a subscription has no natural completion result. After the SEP reached Final status, PR #2953 replaced that statement by defining a `subscriptions/listen` result for server-initiated graceful closure.

The order matters: servers SHOULD send this result before closing the stream. His shutdown routine should therefore return the result for each open subscription first and close the stream afterwards. Code written from the SEP's original wording misses this step, so he should take the exact requirements from the current MCP specification.